A device startup's clinical lead has finished one list of possible harms and another of possible gains for a trial of an implant. A reviewer notes that nothing yet explains why people should be asked to accept those harms.

That explanation goes in Section 2.3.3 Assessment of Potential Risks and Benefits of `FDA-Clinical-Protocol-Template.md`, the FDA clinical protocol template in the clinical-trial-protocol skill of anthropics/healthcare. It follows 2.3.1 on known risks and 2.3.2 on known benefits and assesses the two together.

The template asks her to address each of these points. She gives the rationale for the necessity of exposing participants to risks and summarizes the ways those risks were minimized in the study design. She also includes a justification that weighs the risks of participation against the value of the information to be gained.